**Scheduled tasks and advanced file analysis get reviewed too**

When a scheduled task runs, or when a user chats with advanced file analysis turned on, Claude's shell commands and the sub-agents it starts go to the inference provider for review. Both situations fall under the review that applies to Claude tab sessions in **Manual** mode. This holds for Claude Desktop 19.39161.1 or later connected to Claude Platform on AWS, and no Claude Desktop setting switches the review off.